Felix maintains internal tooling for a game studio and is starting a TypeScript program that will talk to a Model Context Protocol (MCP) server. He has the package installed and one question left: what goes into the constructor, and where do the settings go compared with his program's identity?

In the TypeScript MCP SDK 2.0.0 or higher, the `Client` in the "Build an MCP client" tutorial is created with two arguments:

```typescript
import { Client } from "@modelcontextprotocol/client";

const mcp = new Client(
  { name: "mcp-client-typescript", version: "1.0.0" },
  { versionNegotiation: { mode: "auto" } },
);
```

The first object carries the client's `name` and `version`. The second object carries options, here `versionNegotiation` with `mode: "auto"`, which probes `server/discover` and falls back to the `2025-11-25` handshake. The SDK's default mode is `'legacy'`. Felix swaps in his own tool's name and version and keeps the options object as shown.